**What is an "advisor", and why does it matter for my upgrade?**

*I inherited a Claude Managed Agents agent, and a colleague said to "watch the advisor" before moving it to a newer model. I don't know what that means.*

An advisor is a second model that the agent consults. Claude Managed Agents (beta) requires the agent's model and the advisor's model to form a valid pair after an update, and the API answers with a 400 error if they don't.

Before upgrading, check whether the current advisor pairs with the model you're moving to. If it doesn't, change the advisor's model in the same update that changes the agent's model. The `advisor` change goes in the agent's `multiagent` block, and how much of that block you send depends on its type.